**Diagnosing a 200 with `isError: true`**

A tokenless call to a protected MCP tool, such as a sample `get_my_orders`, sometimes comes back looking like this:

```http
HTTP/1.1 200 OK

{"jsonrpc":"2.0","result":{"isError":true,"content":[{"type":"text","text":"Please sign in"}]},"id":1}
```

Here the HTTP request succeeded and merely wraps a tool error, which doesn't make Claude start sign-in. On a server using lazy authentication, where Claude users sign in only when a protected tool is invoked, the HTTP request itself has to fail. The correct response is `401 Unauthorized` with `resource_metadata` in its `WWW-Authenticate` header.